**How long is a patch safe to leave waiting?**

Tomasz maintains servers for a university department. For years he has batched vendor patches into a monthly maintenance window, assuming attackers need weeks to turn a public fix into something they can use. A colleague asks whether that assumption still holds.

Anthropic says it does not. In its description of the workshop "Cyber at the Frontier, Level 1: Defend at the Speed of AI," the company states, "Attackers now run AI agents," and claims that "the time from a public patch to a working attack has dropped from weeks to hours." On that account, a patch published on a Monday morning could be matched by a working attack the same day. The free 90-minute virtual workshop covers how attackers use AI agents today and why the patch window is now hours, then has participants practice defense with Claude.